**What evidence should I attach before closing the ticket for our spiffe-helper rollout with Idira SWA and the Claude API?**

Attach two things, since neither settles it alone. First, show Claude's reply to a request sent from where the workload runs, not from a laptop. Second, show a successful exchange on the **Authentication events** tab in the Claude Console, at `platform.claude.com/keys/workload-identity?tab=history`. That tab lists the exchanges in which the workload's JWT-SVID, its identity token from Idira Secure Workload Access (SWA), is traded for an Anthropic access token through Workload Identity Federation.

If Claude replied but no exchange shows up, the SDK authenticated with a different credential. Unset `ANTHROPIC_API_KEY` and `ANTHROPIC_AUTH_TOKEN`, then rerun the request.